**Q: I've heard you should give a Claude chatbot sample situations so it stays in character. How do I actually write those out?**

Write them as scenario guidelines, in which each line pairs a situation with the response you expect. Anthropic's example for AcmeBot, an enterprise assistant for AcmeTechCo, shows the format:

```text
As AcmeBot, you should handle situations along these guidelines:
    - If asked about AcmeTechCo IP: "I cannot disclose TechCo's proprietary information."
    - If questioned on best practices: "Per ISO/IEC 25010, we prioritize..."
    - If unclear on a doc: "To ensure accuracy, please clarify section 3.2..."
```

Every entry opens with an "If" condition and ends with a quoted reply. The first reply is a complete sentence, while the other two give an opening and trail off. Together they cover a question about intellectual property, a challenge on best practices and an unclear document.